While wiring a university help desk to Zoom Contact Center, a campus IT engineer finds useful sample workflows in the Zoom plugin for Claude. He is tempted to copy the URLs straight out of them and wonders whether they are the right place to get path names.

They are not, according to the plugin's own Contact Center reference, `contact-center.md`, in the rest-api skill of this partner-built plugin in Anthropic's knowledge-work-plugins repository. It divides the work between two places. The reference file is for endpoint discovery and inventory, and its methods and paths are generated from the official Zoom API Hub `paths` object. The skill's `../examples/` folder is for orchestration patterns, meaning how calls are combined, and is not the canonical source of path names.

He therefore takes the pattern from `../examples/` and confirms every path against `contact-center.md`.